Tomasz runs technology for a fashion retailer and has agreed in principle to adopt AI, yet every planning session stalls and he cannot say exactly why. He would like names for whatever is blocking the work.

Anthropic's "The enterprise AI transformation guide for retail" says the path to AI transformation remains unclear for many retail leaders, and it identifies four obstacles. First, technology stacks are fragmented across e-commerce platforms, point-of-sale systems, inventory management, CRM, and marketing automation. Second, seasonal demand volatility makes ROI, the return on investment, difficult to predict. Third, automation sits in tension with the "human touch" in customer service. Fourth, finding talent that understands both retail operations and AI capabilities remains challenging. Tomasz can sort the objections from his stalled meetings under these four headings: systems, forecasting returns, service style, and hiring.